Marta has inherited her team's plugin listing from a colleague who changed roles. The handover note says nothing about where to check on a pending submission, release an update, see adoption, or take the plugin down if the product is retired. She expects to hunt through several tools.

All of those tasks live in one place. The developer portal at claude.ai/directory/manage covers the whole life of a listing in Anthropic's directory. There a developer submits, follows each submission's status, publishes new versions, sees usage, and changes or delists the listing. Marta can rewrite the handover note around that one address. For the meaning of each status she sees in the portal, the guide "Track your directory submission" gives the explanations.